When a Go application wants Claude to build a slide presentation through the Messages API, it can load the Agent Skill that Anthropic provides under the id `"pptx"`. Three values describe it: the type constant `anthropic.SkillParamsTypeAnthropic`, that id, and a version such as `"latest"`. In the Anthropic Go SDK they form one `anthropic.SkillParams` entry in the container's `Skills` list.

```go
Container: anthropic.MessageCreateParamsContainerUnion{
    OfContainers: &anthropic.ContainerParams{Skills: []anthropic.SkillParams{
        {Type: anthropic.SkillParamsTypeAnthropic, SkillID: "pptx", Version: anthropic.String("latest")},
    }},
},
```